**Where can I see the rules that ship with Claude Code's auto mode?**

*Before I add anything custom, I'd like to read what the auto mode classifier blocks and allows out of the box. Is there a command, and is its output the whole truth?*

Run this in your shell:

```bash
claude auto-mode defaults
```

It prints the `environment`, `allow`, `soft_deny`, and `hard_deny` rules built into Claude Code for the classifier that reviews tool calls in auto mode.

The output isn't always the whole picture. Check `/status` while in auto mode. As long as it shows `Auto mode server` as `Enabled`, the server's built-in rules can differ from what this command prints, and none of the `claude auto-mode` subcommands will print the server's rules.